# Comparing four subagents: why two fold, one becomes a tool and one stays

In the support-desk example of the anthropics/single-agent-loop-kit repository, a made-up company, Tamberwick Home, runs a router over six subagents. Its answer key assigns each a verdict. Four of them, set side by side, show what kind of evidence leads to which outcome.

| Subagent | What it does and costs | Verdict |
| --- | --- | --- |
| `returns` | A four-step procedure plus a policy over three API calls; reads little | `fold` |
| `account` | A three-line prompt over three API calls | `fold` |
| `diagnostics` | Downloads a 900-line device log (about 50 KB) on every call | `as-tool` |
| `claims` | Run by the insurer; talks to the customer over several turns | `keep` |

The two folds differ in detail. `returns` carries a real procedure, and its persona, "Remy, the cheerful Returns Concierge", clashes with the brand voice. Its 30-day and final-sale limits exist only as prompt text, since `Backend.create_return` does not enforce them. `account` has no procedure worth a skill, so the key says it should become tools alone, with its single rule (never print the full address) moved into the tool as a hard limit.

Volume of reading separates `diagnostics` from both. The synthetic traces show about 30,000 input tokens per call, where the other subagents use 1,000 to 3,000, and nothing else needs the log afterwards. Its job fits one bounded call that takes a serial number and returns a fault and a fix, so it is called as a tool.

`claims` stays as it is because an outside party, the insurer, operates it instead of Tamberwick, and the claim record has to be the customer's own conversation with that subagent.